**Two headers to drop when calling Claude through Google Cloud**

Don't send `x-api-key` or `anthropic-workspace-id` when a request goes to Claude Models on Google Cloud (Anthropic managed). A Google access token in an `Authorization: Bearer` header authenticates the call, and the workspace ID travels inside the URL. That URL is project-scoped and stands in for the Claude API's `https://api.anthropic.com`. Python code doesn't have to manage these three differences by hand, because handling them is the job of the `AnthropicGoogleCloud` client in the Anthropic SDK.